**Can an expired Claude Enterprise chat or project be restored?**

No recovery is possible for a conversation or project that was removed because its storage time ended. The same finality applies to data that is deleted immediately when an Owner or Primary Owner saves a new period that excludes it. Permanent deletion of data past its retention period is how the custom data retention controls work for customers on the Claude Enterprise plan.